Referee assignments for a youth soccer league repeat the same names many times, and the scheduling assistant's text edits often fail with a bare "edit failed". The assistant relies on the Claude API's memory tool, where the application's handler edits files under `/memories` when Claude asks. The `str_replace` command swaps the text in `old_str` for new text and can fail in three ways, each with a recommended message.

The file is missing:

```text
Error: The path {path} does not exist. Please provide a valid path.
```

Nothing matches:

```text
No replacement was performed, old_str `{old_str}` did not appear verbatim in {path}.
```

Several places match:

```text
No replacement was performed. Multiple occurrences of old_str `{old_str}` in lines: {line_numbers}. Please ensure it is unique
```

The handler puts the message in the tool result's `content` and sets `is_error` to `true`. Other wording is permitted.